**Do the launch demo write-ups in claude-code-playground share a format, and does each one come with a transcript?**

They share a format, but a transcript is conditional. Every entry in the `launch-demos/` directory of the GitHub repository anthropics/claude-code-playground follows the template file `_template/README.md`. An entry links to a transcript where one can be shared, so the link is not promised for every demo. The entries themselves document demos shown at model launches and include the exact prompt and setup, which is what a reader needs in order to reproduce the demo.